**I figured newer frontier models save money by being smarter and finishing in fewer steps. Is that where Claude Fable 5.1's saving came from?**

Mostly not. In Anthropic's SWE-bench Pro upgrade comparison, the frontier tier gained through price: a lower cache-read price accounts for most of Claude Fable 5.1's saving. A cache read is the charge for prompt tokens served from the prompt cache, and in those agent runs each request's prior prompt was metered that way.

The Opus line shows a related pattern in its pricing. Claude Opus 5.5's token prices are lower than Claude Opus 5's, and the largest drop is on cache reads. Cache-read prices differ by model, so include that rate when you estimate what either upgrade does to your costs.